To have Claude's tool calls executed automatically from C#, pair each tool's schema with the code that carries it out and pass both to the Anthropic C# SDK's tool runner (beta). The schema side is a `BetaTool` (`Name`, `Description`, `InputSchema`) assigned to `Definition`. The code side is `Run = async (toolUse, cancellationToken) => ...`, which finds its arguments in `toolUse.Input`. Those two properties, plus a `Name`, make up a `BetaRunnableTool`. With such an object stored in `getWeatherTool`, create the runner through `ToolRunner` and finish the loop with `RunUntilDoneAsync()`.

```csharp
var client = new AnthropicClient();

var runner = client.Beta.Messages.ToolRunner(
    new MessageCreateParams
    {
        Model = Model.ClaudeOpus5_6,
        MaxTokens = 1024,
        Messages = [new BetaUserMessageParam { Content = "What's the weather in San Francisco?" }],
    },
    [getWeatherTool]
);

Console.WriteLine(await runner.RunUntilDoneAsync());
```